To tell a Model Context Protocol (MCP) server which working directory to use, a developer can pass it as a tool parameter, express it in a resource URI, put it in the server's configuration, or set an environment variable. Each of these states the context more explicitly than guidance that a server is free to ignore. They are the alternatives to Roots listed in SEP-2577, the proposal created on 2026-04-14 that deprecated that feature.